A product manager is about to let her company's shopping assistant remember customers between visits and wonders whether picking a place to save the facts is the whole job.

Anthropic's commerce agents guide (September 2, 2026) treats agent memory as a data-handling design problem as well as a storage one. Memory holds personal data, the facts worth remembering are often the most regulated, and rules differ between jurisdictions. The guide lists four practices:

- Decide which types of memories to hold, and enforce that at the write path with a validator every save goes through, rather than in the prompt alone.
- Let users see, correct and delete what is stored, with deletion wired into account-deletion and data-request flows.
- Set a retention period, since old preferences are likely outdated.
- Make memory a per-deployment switch, so regions that can't take on these obligations can run without it.